# Coordinators and subagents across a pause: questions from an on-call handover

In self-hosted Claude Managed Agents, a coordinator is an agent that lists another agent as a subagent. An engineer taking over an incident asked how this affects a paused subagent.

**"The subagent is `paused`. Is the coordinator covered?"**
No. The coordinator's session isn't paused. Its sandbox can keep its access, and the subagent's calls there can start or finish regardless of the `paused` status.

**"I listed the agent's sessions and saw no coordinators."**
That list excludes coordinator sessions. Find the sessions that carry the agent in `agent.multiagent` (`Agent.Multiagent` in the C# and Go SDKs), and pause each of those coordinators.

**"What happens at the moment we unpause?"**
The agent's own sessions wait for a message or an open call's answer, unless a workflow run ends. A coordinator's session can put the agent to work straight away.

**"Do coordinator sessions need the cleanup for unfinished turns?"**
Yes, if the coordinator isn't paused. After unpausing, an administrator sends each session that hasn't ended a lone `user.interrupt` event. A few seconds later, the administrator reads the status and lists events with `order` set to `desc`, so the newest come first.

**"Why isn't one interrupt enough?"**
It closes open tool calls, but the agent may then answer an earlier message and call tools.

**"When can I stop repeating?"**
The session must be `idle`. In addition, either no `session.thread_status_running` event is newer than the latest interrupt, or the newest `session.status_idle` event shows `budget_reached` in `stop_reason.type`. Applications and workers come back up after the final session meets that test.